**Type checker objects, API accepts: a Managed Agents policy value**

A complaint from the type checker does not always mean the request is invalid. Older Python and TypeScript SDK releases predate one Claude Managed Agents permission policy and do not type-check it, yet the wire API takes it regardless. These two languages, along with Ruby, express it as plain data mirroring the JSON, such as this TypeScript object literal:

```typescript
const defaultConfig = { permission_policy: { type: "auto" } };
```

The value in question is `{"type": "auto"}`, which has the server evaluate each tool call.